The `/vendor-ai-review` report (ai-governance-legal plugin, anthropics/claude-for-legal) closes with two parts on negotiation. "Recommended redlines" consolidates draft edits, which are to be reviewed with counsel before they are sent externally; a critical issue with no fallback is flagged for escalation and gets no proposed language. "If they won't move" addresses each 🔴 (Critical) and 🟠 (Significant) issue, giving the fallback from the team's playbook in the plugin's CLAUDE.md or "escalate — outside fallback", with routing per the escalation table.